**Four `ANTHROPIC_` variables and where they go in an AKS Python client**

An Azure Kubernetes Service (AKS) pod can keep its federation IDs in `ANTHROPIC_FEDERATION_RULE_ID`, `ANTHROPIC_ORGANIZATION_ID`, `ANTHROPIC_SERVICE_ACCOUNT_ID` and `ANTHROPIC_WORKSPACE_ID`. The first three are read with `os.environ[...]` and the workspace ID with `os.environ.get`. Together with a function that returns the Microsoft Entra token (`get_entra_token` below, passed uncalled), they build the Anthropic Python SDK's `WorkloadIdentityCredentials`.

```python
import os

import anthropic
from anthropic import WorkloadIdentityCredentials

credentials = WorkloadIdentityCredentials(
    identity_token_provider=get_entra_token,
    federation_rule_id=os.environ["ANTHROPIC_FEDERATION_RULE_ID"],
    organization_id=os.environ["ANTHROPIC_ORGANIZATION_ID"],
    service_account_id=os.environ["ANTHROPIC_SERVICE_ACCOUNT_ID"],
    workspace_id=os.environ.get("ANTHROPIC_WORKSPACE_ID"),
)
client = anthropic.Anthropic(credentials=credentials)

message = client.messages.create(
    model="claude-opus-5-6",
    max_tokens=1024,
    messages=[{"role": "user", "content": "Hello from Azure"}],
)
```